# Thinking and effort when moving to Claude Opus 5.6

Code written for an earlier model often carries thinking settings that have to go before it calls Claude Opus 5.6 through the Messages API. Which setting that is depends on where the code comes from.

| Starting model | Change |
|---|---|
| Claude Opus 5, 4.8, 4.7, 4.6, 4.5, 4.1, Claude Sonnet 5 | Remove the `disabled` thinking type |
| Claude Sonnet 5.5 | Remove the `between_tools` thinking type |
| Claude Opus 4.6, 4.5, 4.1 | Replace thinking budgets with an effort level |

The effort level influences how much the model thinks, and one level doesn't mean the same amount of thinking on every model. Applications arriving from Claude Opus 5, 4.8, 4.7, 4.6, 4.5, Claude Sonnet 5.5, or Sonnet 5 should set it explicitly. A separate check, on requests that ask for fast mode, applies to those arriving from Claude Opus 5.5, 5, or 4.6.

The code that reads responses changes as well. From Claude Opus 5, 4.8, 4.7, 4.6, 4.5, 4.1, Claude Sonnet 5.5, or Sonnet 5, it has to handle thinking blocks in every response and budget for their tokens. An interface that shows thinking, or the text between tool calls, asks for summaries with `display`, spelled `display_` in the Ruby SDK and `Display` in C# and Go.

Waiting time is the remaining concern. If you stream summaries, use LiteLLM, or have a client that waits for text, show progress and avoid timeouts. That step covers the same eight starting models as thinking block handling, plus Claude Opus 5.5.